At a small robotics company, each developer has assembled a separate setup for Claude Code cloud sessions, with different variables and different install steps. Hana, an Owner of the Claude organization, keeps a wiki page of values to copy, and people drift from it.

Organization-shared environments replace that wiki page. On the Cloud environments page on claude.ai, an Owner creates an environment that fixes the network access level, the environment variables, and the setup script for members' cloud sessions. Hana can turn off personal environments on that same page.

Making her environment the organization's default is a separate step in a different place: Owners choose the default at claude.ai/admin-settings/claude-code. A third page, the Projects page, is where an Owner turns Projects on or off for the organization.